When a connector's request never arrives at the proxy of a Claude Enterprise MCP tunnel, an unrecognized name is one cause. Take the subdomain from the connector URL and look for a matching route in every install, not only one. Either fix the URL or add the missing route if you find a gap. Docker Compose installs have one more place where the name must appear: the `servers` key of `config/tunnel-client.yaml`.